**Tutorial step: which secrets a long-running Python worker needs**

`EnvironmentWorker` is the SDK helper (Python, TypeScript and Go only) that claims work for a self-hosted Claude Managed Agents environment and runs the tools in your container. Its `.run()` method loops until cancelled. Start by reading the settings and building the client:

```python
import os
from anthropic import AsyncAnthropic
from anthropic.lib.environments import EnvironmentWorker


async def main() -> None:
    environment_key = os.environ["ANTHROPIC_ENVIRONMENT_KEY"]
    environment_id = os.environ["ANTHROPIC_ENVIRONMENT_ID"]
    async with AsyncAnthropic(auth_token=environment_key) as client:
        ...
```

The key now sits on the client, which is half of the setup. When you construct `EnvironmentWorker` inside that block, supply the identical value again as `environment_key=`. TypeScript uses the names `authToken` on the client and `environmentKey` on the worker.

Check the value before you start. An environment key begins with `sk-ant-oat01-`. A string beginning with `whsec_` is the webhook signing key (`ANTHROPIC_WEBHOOK_SIGNING_KEY`), which verifies webhook signatures and belongs in neither place.

The code never reads `ANTHROPIC_WORK_SECRET`, and that omission is correct for an in-process worker. The work secret is a per-session value that Anthropic places on each claimed work item as `secret`. There is nothing for you to generate, and a worker that runs tools in its own process takes the value straight from the item. It still needs care: it is meant only for the sandbox that serves its session, so keep it away from logs, images and shared volumes.

This recipe does not carry over to every platform. Console-generated environment keys fail against the Claude Platform on AWS endpoint, and Claude Models on Google Cloud (Anthropic managed) supports neither those keys nor the pre-built workers.